**Using `/permissions` mid-turn**

The `/permissions` dialog, which manages Claude Code's tool permission rules, can be opened while Claude is working. When you add or remove a rule there, Claude Code applies the change beginning with Claude's next tool call, within the same turn. Versions before v2.1.234 worked differently: Claude Code queued the command and held it until the turn finished.